**Routing findings in data-consolidate: class 1 and class 4**

The `data-consolidate` skill in Claude for Manufacturing names two routing findings among its eight mismatch classes. A routing for a part that the item master does not hold is an orphan (class 1), labelled *routing with no matching part*. A routing written for a different revision from the one being quoted or held as current is a *routing revision mismatch* (class 4). For routings, class 4 has no automatic fix, because stripping the revision to make it join would price the new revision on the old one's operations.